Marisol runs desktop support for a parks agency. Rangers tell her that their laptops don't go to sleep while Claude Desktop is running, and office staff on Macs find the pop-up message box cluttered with offers to attach other apps' files and screenshots.

Claude for Government release 2026.12.04.1 added three settings under **Config > Product availability** that handle both complaints. All three are on by default. Turning off **Keep awake** stops Claude Desktop from keeping computers awake, on version 2.7032.0 or later. Turning off **Sharing files open in other apps** and **Screenshots of the screen and other apps** stops Claude Desktop from offering those files and screenshots in Quick Entry, the message box that opens over other apps on Mac, on version 3.6556.1 or later. Marisol checks which app versions her fleet runs and then switches off the settings she doesn't want.